**We inherited hand-written code that stitches Claude's streamed tool input together. Keep it or delete it?**

That depends on your SDK and your needs. Assembling the `partial_json` fragments of a Claude tool-use stream yourself makes sense in two situations: the SDK you use has no accumulator helper, or you want full control over how the input is put together. If neither applies, the SDK's accumulator helper does the assembly for you, and the custom code can go.

Should you keep it, confirm that it starts an empty string at `content_block_start`, appends on each `input_json_delta`, and parses at `content_block_stop` behind a guard. With `eager_input_streaming` on, the result might not be valid JSON.